In a solar installer's site-survey scheduler, the follow-up request to Claude contains a hand-typed line, "You asked to create an event," standing in for what Claude had actually returned.

The Claude Messages API pattern for tool use needs no paraphrase. Claude's tool-calling response goes back as it came, as `{"role": "assistant", "content": response.content}`. It sits after the original user message and before the user message carrying the `tool_result` block, which reports the tool's output. That order gives Claude the full history when it composes its answer.

In Python, `response` is the first reply, `tool_use` is its tool call block and `result` is the calendar's output:

```python
messages = [
    {"role": "user", "content": "Book a roof survey for March 30, 2026 at 10am."},
    {"role": "assistant", "content": response.content},
    {
        "role": "user",
        "content": [
            {
                "type": "tool_result",
                "tool_use_id": tool_use.id,
                "content": json.dumps(result),
            }
        ],
    },
]
```